**Is there a Claude plugin for Lithuanian legal research? I keep worrying about citations I can't trace back.**

Yes. Vasara is a plugin listed in the Claude marketplace for searching case law and legislation across Lithuania and the EU. Its listing describes the search as coming "with verifiable citations" and says that the plugin "gives Claude direct access to Lithuania's primary legal sources – with citations it can verify." That claim about verifiability is made by the listing itself. The primary sources in question include national legislation and court decisions, and the coverage extends beyond Lithuania to EU law. The marketplace page has an "Add to Claude" button for adding Vasara.